**I've drafted plenty of offer letters. Am I right that the at-will clause in the job-post-builder template is conditional and covers both parties?**

Right on both points. The Employment At-Will section of the offer letter template, in the job-post-builder skill of Anthropic's Small Business plugin, carries the instruction "Include or delete depending on jurisdiction and employment type". Its wording applies in both directions: either the employee or the company may terminate the employment relationship at any time, with or without cause or advance notice. The template classes at-will employment as a US term, which outside the US is only a placeholder for the equivalent local terms. It also names at-will provisions among the items that qualified legal counsel should review.